A PHP developer behind a gym's class-booking assistant strips all of Claude's earlier thinking blocks whenever the code forces a booking tool or adjusts effort. He fears a 400 error, having learned that some mid-conversation edits cause one.

For these two changes the stripping is unnecessary. In the Claude API, on models with preserved thinking, editing the tools, the system prompt or an earlier message invalidates later thinking blocks. Changing `tool_choice` or the effort level does not: the thinking blocks stay valid. The setting is spelled `toolChoice` in PHP and Java, and `ToolChoice` in C# and Go.

Prompt caching is a separate matter. Changing `tool_choice` invalidates the messages cache, and changing `output_config.effort` can invalidate it too, plus the tool and system caches on some models. The thinking blocks remain valid even then.